Overly narrow results from Claude can come from a prompt packed with detail, because each detail receives weight in the answer. One such prompt mentions 12 patient-derived organoid lines, imaging every 6 hours, a spinning-disk confocal and slow segmentation in CellProfiler, then adds the scientist's own guess that deep-learning segmentation is where AI would help most. AI Fluency for Scientists (beta), a Claude Academy course, presents it as a case of too much context and warns that more information can bias Claude.